When the API stops accepting a beta value configured on a memory store in the Anthropic Terraform provider, the remedy is to fix the list of values and run the command below.

```shell
terraform apply -refresh=false
```

The `anthropic-beta` header for this resource always includes `agent-memory-2026-07-22`, plus the provider's `betas`, plus any extra strings given on the resource. Editing only those extra strings results in an in-place update. They are listed in the optional `betas` argument of `anthropic_beta_memory_store`.